A successful test against one Claude Compliance API endpoint does not prove that a request is complete. When no version is specified, certain endpoints go ahead and treat the call as version `2023-06-01`, while others return a 400 `invalid_request_error`. Consistent behavior across all endpoints comes from always sending the `anthropic-version` header with an available version, as in this cURL argument:

```bash
-H "anthropic-version: 2026-10-21"
```